Roughly 10 years for a written contract against roughly 5 years for an oral one: these are the typical Illinois limitation periods hinted under 735 ILCS 5/13-206 and 735 ILCS 5/13-205 respectively, with about 2 years for personal injury under 735 ILCS 5/13-202. None of the three figures is confirmed, and each row still has to be filled in and checked by a clinic supervisor. They come from the Illinois placeholder bands file, `IL.md`, in the Claude for Law School Clinics plugin of Anthropic's claude-for-legal repository.